**Finding your endpoint under someone else's server name**

A publisher may discover that the URL of their remote Model Context Protocol (MCP) server also appears under a different name in a namespace someone else controls. Being first to list the address did not reserve it. Neither party gains the ability to publish, edit, or change the status of the other's listing. The preview MCP Registry allows this, since several server names may point to one remote URL.